**Code review: a Python constants file for Claude Fable 5.1**

The pull request adds this module:

```python
MODEL_IDS = {
    "claude_api": "claude-fable-5-1",
    "amazon_bedrock": "anthropic.claude-fable-5-1",
    "bedrock_runtime": "global.anthropic.claude-fable-5-1",
    "microsoft_foundry": "claude-fable-5-1",
}

REFERENCE_LINKS = {
    "system_prompt": "TODO",
    "fable_system_card": "TODO",
    "mythos_system_card": "TODO",
}
```

*Comment on `MODEL_IDS`.* The four values are correct for Claude Fable 5.1. The two Amazon Bedrock entries carry prefixes that the Claude API and Microsoft Foundry entries lack, and a later maintainer may be tempted to "normalize" them. Please add a comment saying that the differences are intentional, and link "Model IDs and versioning" (https://platform.claude.com/docs/en/about-claude/models/model-ids-and-versions), the Claude Platform page that explains the workings of model IDs, aliases and pinned snapshots.

*Comment on the two system card keys.* Collapse these into one. Anthropic published a single system card for Claude Fable 5.1 and Claude Mythos 5.1, so both keys would hold the same URL. Claude Mythos 5.1 offers the same capabilities as Claude Fable 5.1, but only to organizations verified through Anthropic's verification programs.

*Comment on `system_prompt`.* The name is ambiguous. The prompt published in the Claude Platform release notes is the one Claude Fable 5.1 uses on claude.ai and the Claude apps, and the key should say so, to keep anyone from mistaking it for our own application's prompt.

Suggested replacement:

```python
REFERENCE_LINKS = {
    "claude_apps_system_prompt": "https://platform.claude.com/docs/en/release-notes/system-prompts/claude-fable-5-1",
    "fable_and_mythos_system_card": "https://www.anthropic.com/claude-fable-5-1-mythos-5-1-system-card",
    "model_ids": "https://platform.claude.com/docs/en/about-claude/models/model-ids-and-versions",
}
```